Claude Sonnet 5.6 and Claude Haiku 5.5 are the two smaller current-generation models recommended for a low-cost worker agent in a Claude Managed Agents (beta) multiagent roster. A worker is a separate agent that the coordinator delegates to, typically for searching, reading and extracting. Claude Haiku 5.5 (`claude-haiku-5-5`) is the usual choice for that role. Claude Sonnet 5.6 is the option when the worker needs more judgment.